Anthropic's `bar-prep-questions` skill, part of the Law Student plugin in the claude-for-legal repository, distinguishes two kinds of Uniform Bar Exam (UBE) jurisdiction. Pure UBE jurisdictions administer the exam's three parts, the MBE, MEE and MPT, under one set of rules and test no state-specific content. Many UBE states also require a separate state law component; the skill's examples are the NY Law Exam and the DC Mandatory Course. It describes such components as pass/fail or supplementary and not graded into the UBE score.